# Keyword Search in the Salesforce REST API

Anthropic's claude-tag-plugins repository includes a Salesforce plugin, and the API reference in its salesforce-api skill describes how to search Salesforce with SOSL, the platform's search language. Four endpoints serve this purpose, each relative to `/services/data/vXX.0/`.

`GET /search` accepts raw SOSL in the `q` parameter. `GET /parameterizedSearch` is the simpler form: it takes a keyword in `q`, a repeatable `sobject`, the per-object parameters `{Object}.fields`, `{Object}.where` and `{Object}.limit`, an `in` value (`ALL`, `NAME`, `EMAIL`, `PHONE` or `SIDEBAR`), and the limits `overallLimit` and `defaultLimit`. `GET /search/scopeOrder` returns the objects the user has pinned or uses often, which make useful defaults for search scope. `GET /search/suggestions` returns typeahead-style suggestions and takes `q` and `sobject`.

A raw SOSL statement has this grammar:

```
FIND {term} [IN searchGroup] [RETURNING objSpec[, ...]] [WITH ...] [LIMIT n]
```

The search group is one of `ALL FIELDS`, `NAME FIELDS`, `EMAIL FIELDS`, `PHONE FIELDS` or `SIDEBAR FIELDS`. Each object specification after `RETURNING` names an object and its fields, and can carry its own filter, sort order and limit:

```
Account(Id, Name WHERE Industry='Tech' ORDER BY Name LIMIT 10)
```

The term inside the braces follows two rules. These characters need a `\` in front of them: `? & | ! { } [ ] ( ) ^ ~ * : \ " ' + -`. Several words together are combined with AND, so `{acme west}` asks for both words, and a search for either of two words has to be written out as `{acme OR apex}`.